**Why a Code session is missing after an import**

A Code session that doesn't show up on the new device after a Claude Desktop on third-party (3P) import may have been started with no folder chosen. Such a session uses a private folder, and a new device normally doesn't trust it. The rule behind the omission is folder trust: Code sessions and Code scheduled tasks are imported only when their folder is trusted on the receiving device. Imported projects and tasks also arrive with no folders connected to them.